Order matters in the `user` message that ends a wait, as Anthropic's Python loop for async tools on the Claude Messages API builds it. Answers to the calls in Claude's latest response lead, and final results of earlier slow calls trail them. When a final result is included, the reply to the wait tool reads "A result arrived." Otherwise it reads "No news. The wait ended after N seconds." while work continues, or "No call is running." That reply is a plain `tool_result` for the `wait` call.

```python
{"role": "user", "content": [
    {"type": "tool_result", "tool_use_id": wait_id, "content": "A result arrived."},
    {"type": "tool_result", "tool_use_id": run_tests_id,
     "content": "Output of the tests of api:\n227 passed, 1 failed (test_login)"},
]}
```